**Who can read a Claude model's earlier reasoning?**

Reasoning stored in a `thinking` block is readable by the Claude model that wrote it and by a fixed set of other models, not by every model. A block from Claude Opus 5 is read by Claude Opus 5 itself and also by Claude Fable 5.1, while a block from Claude Fable 5.1 is not read by Claude Opus 5 or Claude Fable 5. When a block is replayed, the Claude API tests the current model against this rule of producer or permitted reader. That test is the preserved-thinking model check.